Twenty minutes after his company clicked accept on its negotiated AWS deal, the developer of a PDF-summarizing tool has refreshed the Claude Console a dozen times. The panel that he was told to look for isn't there, and he suspects his browser.

He is waiting for the **HIPAA compliance** card, which is how an organization enables HIPAA readiness on Claude Platform on AWS. After the private offer is accepted, the card can take a day or more to appear, so a short absence is expected.

Meanwhile he can confirm the requirements: an active private offer, an organization without a Zero Data Retention (ZDR) arrangement, and a sign-in with the Admin role. If the card still doesn't appear, or the organization doesn't meet these requirements, the contact is the Anthropic account representative or the Anthropic sales team at claude.com/contact-sales. Enabling HIPAA readiness is permanent.